A latency dashboard might show slower starts on exactly those Claude Messages API calls that a second model answered. The explanation is that the requested model declined before writing anything, and its attempt is part of the time to first byte. This is the latency cost of server-side fallback, a beta feature. Its sticky routing lets later requests in that conversation go straight to the fallback model for about 1 hour, skipping an attempt that is likely to be declined.